**`autoMemoryEnabled: false` and `CLAUDE_CODE_DISABLE_AUTO_MEMORY` in Claude Code**

Both of these turn off auto memory, the notes Claude writes for itself across Claude Code sessions. Placing `autoMemoryEnabled` in a project settings file disables it for that one project's local sessions, and it must be the settings file your sessions load:

```json
{
  "autoMemoryEnabled": false
}
```

`CLAUDE_CODE_DISABLE_AUTO_MEMORY` is the environment variable option. Setting it to `1` disables auto memory in local sessions:

```text
CLAUDE_CODE_DISABLE_AUTO_MEMORY=1
```